`https://www.googleapis.com/auth/cloud-platform` is the OAuth 2.0 scope on the Google access tokens that authenticate requests to Claude Models on Google Cloud (Anthropic managed), the Claude API run by Anthropic and reached through a Google Cloud project. Every request carries one of these tokens in its `Authorization` header, using the bearer scheme:

```text
Authorization: Bearer ACCESS_TOKEN
```

`ACCESS_TOKEN` stands for the Google OAuth 2.0 access token itself.